**Strict tool use (`"strict": true`) in the Claude API**

Strict tool use makes each completed tool call match the tool's `input_schema`, the JSON Schema object that defines the parameters the tool expects. You turn it on by adding `"strict": true` to the tool definition, next to `name`, `description` and `input_schema`. The guarantee concerns the input of completed calls. Whether a tool gets called is controlled by a different parameter, `tool_choice`.

```json
{
  "name": "get_weather",
  "description": "Get the current weather for a location.",
  "strict": true,
  "input_schema": {
    "type": "object",
    "properties": { "location": { "type": "string" } },
    "required": ["location"],
    "additionalProperties": false
  }
}
```